**Reading the events a deployment sends to new sessions**

To see in Terraform which events a Claude Managed Agents deployment sends to a session right after creating it, look at three nested attributes: `system_message`, `user_define_outcome` and `user_message`. None of them can be set through the data source, since each is read-only. They make up the nested schema of the `initial_events` list, which the `anthropics/anthropic` provider exposes on its `anthropic_beta_deployment` data source.

```text
initial_events   (Attributes List, read-only)
  system_message
  user_define_outcome
  user_message
```